**How the MongoDB fraud-review cookbook divides its code**

Claude Managed Agents is Anthropic's hosted runtime for stateful, tool-using agents: an agent and a sandboxed environment are defined once, then run in sessions that persist files, tool state and conversation across turns. One of its tutorials in Anthropic's claude-cookbooks GitHub repository, "Fraud Review Agent with MongoDB Atlas and Claude Managed Agents", splits its code between a notebook and a companion package, `managed_agents/mongodb_on_cma`.

The dividing line is whether code is meant to be read or only imported. Teaching code is written inline in the notebook. That covers the four retrieval pipeline builders, the custom-tool handlers and the `requires_action` gate loop. A reader who wants to see how the agent retrieves from MongoDB or how its custom tools are handled therefore studies the notebook, because none of those definitions are in the package.

The package is setup boilerplate. Its README says that it "holds only the pieces the notebook imports rather than reads."

Two of its modules show what kind of material falls on that side. In `config.py` are the tunables, the index names and `supports_rank_fusion`, which is the MongoDB server-version check. The job of `seed.py` is to load the cookbook's fixture, which is plaintext and is kept outside the package directory, at the relative path `../example_data/mongodb_on_cma/`. Both modules supply things that the notebook needs in order to run, and neither defines a retrieval builder, a tool handler or the gate loop.